**Claude 101 prerequisites**

Claude 101 on Claude Academy asks for a Claude account, and any plan qualifies: Free, Pro, Max, Ultra, Team, or Enterprise. It assumes no prior experience with Claude or with other AI assistants. There is one limit on hands-on practice. A few features in the course need a paid plan to try: Cowork and Research need Pro, Max, Ultra, Team, or Enterprise, and Enterprise Search needs Team or Enterprise. Each lesson notes where such a requirement applies.